**I'm looking at Claude Haiku 5.5 to keep costs down, but do I give up the big context window or thinking by going that cheap?**

You keep both. Claude Haiku 5.5 has a 1M-token context window and a max output of 128K tokens on the synchronous Messages API, the same limits as Claude Opus 5.6 and Claude Sonnet 5.6.

Pricing starts from $0.10 per million input tokens and $0.50 per million output tokens. Treat those as "from" prices and check the full price list when you budget.

Claude Haiku 5.5 supports adaptive thinking, meaning it decides how much to think, steered by the effort parameter. Effort defaults to `medium` on the Claude API. Its reliable knowledge cutoff is June 2026.